When Claude declines a request in Lucas's chemistry lab-notebook assistant, the app shows an error and the researcher has to start over. Lucas is upgrading to Claude Opus 5.6 and wants refused requests retried.

Fallback setup is part of the `migrate` subcommand of the `claude-api` skill, run as `/claude-api migrate` in Claude Code. It adds code that retries refused requests by one of three means: server-side fallback, the SDK middleware, or a fallback credit. The server-side setting is typically:

```text
fallbacks: "default"
```

The skill does this when the target is one of these models:

* Claude Fable 5.2, Claude Fable 5.1 or Claude Fable 5
* Claude Opus 5.6, Claude Opus 5.5 or Claude Opus 5
* Claude Sonnet 5.6 or Claude Sonnet 5.5

Claude Opus 5.6 is listed, so Lucas names it as the target along with the files to migrate.